After copying a half-finished project to a new laptop, a regulatory affairs associate wonders which files he has to bring along before the trial protocol can be assembled. The clinical-trial-protocol skill in the healthcare plugin of Anthropic's anthropics/healthcare repository saves its progress as waypoint files, in a `waypoints/` folder. Its Step 5, which joins the drafted parts into one protocol, requires five of them:

```
waypoints/intervention_metadata.json
waypoints/02_protocol_metadata.json
waypoints/02_protocol_foundation.md
waypoints/03_protocol_intervention.md
waypoints/04_protocol_operations.md
```

Having the files is not enough by itself. `waypoints/02_protocol_metadata.json` must also show `step_4_status: "completed"`, which confirms that Step 4 finished. The three markdown files hold the protocol text to be joined, and both JSON files get updated when Step 5 marks the protocol complete.